**Q: My understanding is that the CAIS onboarding example in Claude for Financial Advisors is one question and done, with no follow-ups even when CAISey suggests some. Right?**

That's right. The plugin's rules tell Claude to ask CAISey, CAIS's assistant, the interval fund question ("What is an interval fund, and how do its repurchase windows work?") once and to ask nothing after it. CAISey offers follow-up topics, but Claude is told to leave them unasked. The question also names no household, so it carries no identity request, a point for which the rules refer to "The questions" in the plugin's `ask-caisey.md` file.